`input_schema` describes the arguments of a client tool, a tool that your code runs, in the Claude Messages API. It sits beside `name` and `description` in the tool's definition, and the definition goes in the request's `tools` array. This Python example declares one required string argument:

```python
weather_tool = {
    "name": "get_weather",
    "description": "Get the current weather in a given location",
    "input_schema": {
        "type": "object",
        "properties": {
            "location": {"type": "string", "description": "City and state"},
        },
        "required": ["location"],
    },
}
```

Pass it as `tools=[weather_tool]` to `client.messages.create`.